A user with 10–30 tools and mixed usage should leave the loading decision to Claude by choosing Auto. At 30+ tools, or with multiple connectors connected, two options fit: On demand, in which Claude searches and loads only relevant connectors, or Auto again. Both are modes of the Tool access setting for connected services, found in chats on Claude, Cowork, Claude Desktop, and Claude Mobile (iOS and Android).